During code review for a library's catalog assistant, a senior engineer points at the last branch of a `switch` statement. It throws an exception for any event name outside the list that the author knows from Claude's streamed responses. The author calls this strictness a safety feature.

For the Claude Messages API it is a future outage. Anthropic's versioning policy permits new streaming event types to be added, and client code is expected to handle unknown ones gracefully. The parser can keep its branches for `message_start`, `content_block_start`, `content_block_delta`, `content_block_stop`, `message_delta`, `message_stop`, `ping` and `error`. The default branch should let reading continue, for instance by logging the unfamiliar name and moving to the next event, so that a patron's answer still finishes.